**To show how long each plugin share has existed, I subtract `granted_at` from today. Any catch?**

Yes, the age can come out too short. On a `plugin_share` object in the Claude Enterprise Plugins API, `granted_at` starts as the time the share was given. If the plugin's owner later changes that share in claude.ai, the field becomes the time of the change. A share given in March and edited in August reports the August time.

Label the column "granted or last changed" instead of "shared since". The same field drives the sort order: `GET /v1/organizations/plugins/{plugin_id}/shares` (member-owned plugins, scope `read:plugins`) returns shares by `granted_at` descending, so a recently edited share sorts ahead of untouched shares that were given before that edit.